**The webhook calls come from Zoom, so I can trust the request body and skip extra checks in my chatbot handler, can't I?**

No. The handler checklist in the Team Chat webhook events reference of the partner-built Zoom plugin, in Anthropic's knowledge-work-plugins GitHub repository, opens with two items that say otherwise for a Zoom Chatbot API webhook handler. The first is to verify the request, following Zoom's verification guidance. The second concerns the payload, meaning the data that arrives with the event: "Parse payload carefully (treat as untrusted input)." The checklist lists these as separate items, so a handler is expected to do both. For how verification is performed, it points to Zoom's own guidance.